**`spend check failed: spend precheck timed out`**

The Claude apps gateway logs `spend check failed: spend precheck timed out` when spend checks time out, which can happen with spend limits on if `store.max_connections` is too small for a replica's load and checks wait for a Postgres connection. Lowering that pool setting is one of three ways to make the gateway's connection total fit the database. The others are raising the database's `max_connections`, and running fewer replicas or having the orchestrator start fewer extras in a rolling update.